# How to Choose a Template Disclosure from the Claude for Financial Advisors Checklist

The SEC compliance checklist used by the compliance skill in Anthropic's Claude for Financial Advisors plugin contains a library of required or typical disclosures. There are five templates, and each is to be adapted to the firm's approved language. The checklist reflects the rules as of July 2026.

1. **Identify the firm with the general advisory template:** "Advisory services offered through [Firm], an SEC-registered investment adviser. Registration does not imply a certain level of skill or training."

2. **For investment results, use the performance template:** "Past performance is not a guarantee of future results. All investing involves risk, including possible loss of principal. Performance shown is net of fees unless otherwise stated. [Benchmark] shown for comparison; you cannot invest directly in an index."

3. **For projections, use the forward-looking template:** "Projections and forward-looking statements are hypothetical in nature, do not reflect actual results, and are not guarantees of future results."

4. **For a testimonial, fill in who gave it, whether it was paid for, and any material conflicts:** "This testimonial was provided by a current client [/ non-client]. [No] compensation was provided. [Material conflicts: ...]"

5. **For a third-party rating, fill in the rating, the award date, the period covered, the provider and the compensation status:** "[Rating] awarded [date] for [period] by [provider]. [Compensation [was/was not] paid to receive or promote the rating.]"

6. **Adjust the wording.** Replace each bracketed placeholder with the facts of the communication, and bring the text in line with the language the firm has approved. For high-stakes reviews, check the result against current SEC guidance.